**Sign-off, as the term is used in eval building**

A sign-off is a literal pause in which the builder of an eval shows a proposal to the eval's user and waits for approval. Evals of Claude-powered applications always need two: one on the input examples and one on the grading method. The user should be able to say "those are the cases I care about" and "that's measuring the right thing." These approvals are the real product of the work, since plausible inputs and a sensible-looking rubric that the user never saw yield an eval nobody trusts.